# Worked Example: A Bakery Hires a Shift Lead

This illustration follows the role intake instructions of job-post-builder, a skill in Anthropic's Small Business plugin. Suppose the owner of a 12-person bakery writes: "I need a Shift Lead, on-site, reporting to me. They'll open the shop, schedule staff and handle ordering. Two years of experience required. When the offer's ready, send it to DocuSign."

**Extract and confirm.** The message already contains a title, a reporting line, a location policy and a delivery preference. The skill tells Claude to pull such details out and confirm them rather than re-ask, and that includes the DocuSign request.

**Sort the qualifications.** Key responsibilities are three to five things that the hire will own day to day, so the owner's three duties fit. Two years of experience is a must-have, a category for hard requirements such as years of experience, specific skills and credentials. No nice-to-haves, meaning qualifications that are preferred but not required, were mentioned.

**Ask once for the rest.** The gaps go into a single grouped message instead of a series of separate questions. That message would cover:

- any nice-to-have qualifications;
- the salary band, if the owner has one, with a flag that the compensation range needs HR or legal sign-off;
- whether an earlier job description or template sits in Google Drive, in M365, or on the owner's Desktop;
- how the interviews will run.

**Offer a default.** If the owner has no interview plan, the default for a business under roughly 25 people applies, since such a business has no recruiter and no skip-level interviewer. It is two owner-run stages plus a work sample: a 20-minute screening call, a working interview, and a short final talk on terms and start date. Claude confirms this plan before proceeding.